**`/plugin configure` in Claude Code**

`/plugin configure <plugin>@<marketplace>` is a command that a user runs inside a Claude Code session. It opens the plugin's configuration dialog at any time, the same dialog that can appear when the plugin is installed or enabled. The dialog lists the options that the plugin declares in its `userConfig` manifest key. For a plugin called `my-plugin` from a marketplace called `my-marketplace`, the command is:

```text
/plugin configure my-plugin@my-marketplace
```